**We keep everything in Notion, and my partner likes Canva. Can outreach-composer put our email sequences there, and what if one isn't hooked up?**

It can, if that is your stored output preference. For a preference of docx, md, notion or canva, the outreach-composer skill in Anthropic's small-business plugin has Claude deliver the same content in that form. That means a DOCX or markdown file, a Notion page created via the connector, or a Canva Doc created via the Canva connector. A Notion page goes to a named destination and never overwrites anything. A Canva Doc is a new design on each run, named with the date, and tables become lists. If Notion or Canva isn't connected, Claude is told to fall back to the HTML visual artifact and to say why. The recap and the approval question stay in chat in every case.